Before adding anything to his Claude Code setup, Tomasz, a freelance mobile developer, likes to know whether a tool keeps to his machine or talks to something outside it. He is looking at Cortex AppSec (Palo Alto Networks), a security plugin for Claude Code in the Claude plugin marketplace.

The "What's included" list on the plugin's marketplace page answers his question. One of the plugin's components is named Cortex Appsec, and the listing marks it with the label "Sends data to another service." Tomasz therefore knows that installing the plugin brings in a part that passes data to a service elsewhere. The same list shows two other entries, PreToolUse and PostToolUse, whose labels describe when they run. The note about sending data is attached to the Cortex Appsec component.